**What actually happens to a Claude API key after it's revoked? Can I switch it back on?**

I assumed revoking was like a pause button. My plan was to revoke a key while a project is on hold and bring it back next quarter. What state does it end up in?

**Answer:** Revocation in the Claude API is not a pause. After you call `POST /v1/organizations/api_keys/{api_key_id}/revoke`, two things change: the key's `status` becomes `archived`, and any request that uses the key is refused. The change is permanent and can't be undone, so the revoked key won't be available next quarter. If you expect the project to need this same key later, don't revoke it now. Any script or service still sending that key will have its requests refused after the revocation.